**Q: Tempted to switch on JavaScript execution for Claude's browser tool everywhere, just for convenience. Any reason not to?**

There is. `javascript_exec` is disabled by default in the browser use tool (`browser_toolset_20260801`) and should stay that way unless a task needs it. Claude works with content from the open web, where any page can hold text written to manipulate it.

When the member is enabled, your executor runs the call's `text` as JavaScript in the page context and returns the value of the last expression as text. For an input like this, the result would be the string `2`:

```json
{ "text": "1 + 1" }
```

Where a task does require it, set `"javascript_exec": { "enabled": true }` inside the toolset entry's `configs`.